The Ratehub Mortgage plugin for Claude lets users narrow their Canadian mortgage rate results with three details: the home price, the down payment and the location. Ratehub says on its Claude marketplace listing that customizing the search this way shows personalized mortgage rates that the user "can actually qualify for." The tailored options can then be compared side by side.